**`temporarily_unavailable` and the 529 error**

`temporarily_unavailable` is a `reason` in `usage.fallback_credit`, the outcome object of Claude Platform's fallback credit beta, and it means that the credit token from a refusal couldn't be checked. The remedy is to send the identical request again before the token's 5 minutes end. How unavailable redemption shows up depends on the redemption mode: `strict` answers with a 529 error, and `best_effort` serves the retry and charges the normal price.